**Decision Guide: What a Claude for Manufacturing Skill May Claim When Evidence Is Thin**

The shared file `computed-figures.md` in Anthropic's Claude for Manufacturing plugin tells skills how to report results that are missing, unverified or unreadable. One of its targets is the "confident absence," a statement made after a single search that a machine has no history or that no PM plan is in the library, when the record did exist.

**A query or filter returned nothing.** Claims such as "has no history," "no plan exists" or "not in the file" cite the exact query or filter that produced the empty result.

**The search tool may be incomplete.** The file notes that SharePoint search under-reports. The skill either enumerates the folder or says "not found by search" in place of "does not exist." The file treats these as different claims, and only "not found by search" was earned.

**The session cannot run code.** Any count was then made by reading. The skill writes "counted by reading, not computed — verify before relying on it" on the figures block (the table listing each reported number and how it was obtained) and beside any figure that matters. A hand count is never presented as computed. The file describes this as the plugin's `absent-is-not-zero.md` applied to the method rather than the data: an unverified number labeled as unverified is useful, while one dressed as computed is worse than none.

**A figure cannot be read.** It is still reported as unreadable. The figures block carries a row with the reason, never a guess.

**A computed figure points to a fix.** Computing is not applying. Anything that changes data still needs the user's yes.